**Our wrapper always sends `{"type": "clear_thinking_20251015"}` and only adds `keep` if the caller supplies one. That falls back to each model's normal behavior, right?**

It doesn't. In the Claude API context editing beta (`context-management-2025-06-27`), the per-model default applies only when the request omits the thinking-clearing strategy entirely. Including it without `keep` applies `{type: "thinking_turns", value: 1}` on every model. On Claude Haiku 5.5 or Claude Fable 5.2, which keep all prior thinking by default, your wrapper therefore switches callers to one-turn retention. To get the model's own default, drop the edit when no `keep` is given. If your code spans several model classes, it is better to include the strategy with an explicit `keep`, such as `"all"`.